Messaging between projects is a Claude feature announced in the Claude changelog under the headline "Projects can now message each other." According to that entry, a user can let one of their projects send messages to their other projects. The feature is in beta, and the plans named for it are Pro, Max, and Ultra.